After an environment is deleted with `DELETE /v1/environments/{environment_id}` in the beta Claude API, the confirmation reports what happened and which environment it concerned. The kind of response is in `type`, fixed at `"environment_deleted"` (its default value too). The identifier is in `environment_id`, and a deprecated `id` field repeats it. Together these three fields make up the object named `BetaEnvironmentDeleteResponse`.